**Troubleshooting MCP Server Card discovery**

Server Cards are optional HTTP metadata documents that describe remote MCP servers before connection. The entries below follow SEP-2127, created 2026-01-21 and now Final.

**Symptom: a server publishes no card.**
This is permitted. Cards are optional and fully backward compatible, and a server without one works through standard MCP connections and runtime discovery. Connect with a configured endpoint.

**Symptom: an older client never fetches the card.**
Nothing is broken. A client that lacks card support can ignore cards and use its configured endpoints, because core MCP protocol messages and connection flows did not change.

**Symptom: the card lists no tools.**
Cards shipped without primitives (tools, resources, prompts) on purpose. The reasoning was that discovery should not wait for them: installing and configuring a server in an IDE, or indexing it in a registry, can be done without seeing the tool list first. Call `tools/list` after connecting to get the tools.

**Symptom: a DNS lookup for a TXT record finds nothing about the server.**
TXT records in the manner of DKIM or SPF were considered and found too restrictive. They support only domain-level discovery and would fail for path-based or port-based MCP servers.

**Symptom: the main endpoint's response has no header pointing to the card.**
Advertising card locations in headers similar to Link headers was another considered alternative. It forces a request to the main endpoint before anything else, which removes many of the advantages of discovering a server ahead of connection. Try the recommended location, `<streamable-http-url>/server-card`, or the domain's AI Catalog, which can be published at `/.well-known/ai-catalog.json` and links to or embeds cards.